What a service account's roles allow is the ceiling on what a token can do, even when that token carries the `org:admin` scope. The rules that grant this scope have a stated place of management, which is the Console. These two points about service accounts, the named non-human identities in an Anthropic organization, come from the Anthropic Terraform provider's reference page for the data source `anthropic_service_account`, under its org-level role attribute `organization_role`.